**Why does Spellbook's CEO think contract review needed large language models in the first place?**

Scott Stevenson, CEO and co-founder of the legal AI company Spellbook, points to how manual the work used to be. Before large language models, he said, lawyers reviewed 50-page contracts in Microsoft Word, reading every line to find issues and mistakes, editing by hand, and copying and pasting between agreements. His argument is that models suit this task better than people do: "AI is really good at issue spotting, and humans are not very good at it." He credits the models' handling of free-form text, and said of the product, "No one could have built this before large language models."